**Claude Enterprise: where do I change the default model and effort caps? In the analytics dashboard?**

No, those controls are in your organization settings. That is where you set the default model, which most members keep because they never touch the model picker, and the effort caps, which limit the effort level a role can use. The analytics dashboard has a different job: it is what your regular spend review runs from, showing trends such as spend by model, top consumers and where usage is climbing. In practice you read the dashboard to decide what needs adjusting, then go to organization settings to change the default model or an effort cap.